**Switching models can move the between-tool notes to another block type**

Suppose a tool-calling app on the Claude API reads Claude's running commentary from `text` blocks and then moves to `claude-opus-5-5`. On that model the notes between tool calls are written as `thinking` blocks, and they are called progress updates (beta). The same is true of `claude-opus-5-6`, `claude-sonnet-5-6`, `claude-sonnet-5-5`, `claude-fable-5-2`, `claude-fable-5-1`, `claude-fable-5`, `claude-mythos-5-2` and `claude-mythos-5-1`. Models that are not among these nine keep writing such notes as `text`.